Value datum, aggregate datum and data cube are the three data patterns described in the Allotrope Simple Model (ASM) schema overview of the instrument-data-to-allotrope skill, in Anthropic's bio-research plugin. A value datum is a simple value paired with its unit. An aggregate datum collects related values in a `measurement-document` array inside a `measurement-aggregate-document`. A data cube holds multi-dimensional array data. The value datum looks like this:

```json
{
  "value": 1.5,
  "unit": "mL"
}
```